**The "Accessing Claude with the API" module**

"Accessing Claude with the API" is the first module of the Claude Academy course "Building with the Claude API." It has eight lessons: Accessing the API, Getting an API key, Making a request, Multi-Turn conversations, System prompts, Temperature, Response streaming, and Structured data. A quiz on accessing Claude with the API follows the last lesson, and the Prompt evaluation module comes next.